An engineer on a school district's parent-portal team has spent days trying to work out whether an old calendar system can sync with the new feature. Nobody set a stopping point, and the release is waiting on the answer. The write-spec skill in Anthropic's product-management plugin lists time-boxing investigations among its ways to prevent scope creep, the gradual growth of a project beyond its agreed size. Time-boxing means fixing a limit on the inquiry in advance and deciding what happens when the limit runs out. The skill's example rule is "If we cannot figure out X in 2 days, we cut it". For the portal team, X is the calendar sync. They would agree on the limit at the start, and if the question is still unresolved when time is up, the sync comes out of this release.